Starting a recipe app from an empty folder, a hobbyist named Lucía has to create a file that tracks which features work. She has never written one and is unsure what to put in it on day one.

The Claude Code config README in Anthropic's repository anthropics/cwc-long-running-agents offers a minimal starting point for this results file, which the `verify-gate.sh` hook guards. Every feature begins as failing:

```json
{ "feature-1": { "passes": false }, "feature-2": { "passes": false } }
```

The names `feature-1` and `feature-2` are placeholders, so Lucía replaces them with the names of her own features. She saves the file as `test-results.json`, the default name. The layout is a suggestion and not a required format, because the hook only cares that the file exists and that the agent opened evidence before touching it.